Reading a full briefing on a customer, a partnerships lead sees that one of his contacts has started a role at another firm. He needs to know whether she quit or just took something on in addition.

In the Common Room plugin's account-research skill, a full overview includes recent activity at the account. Claude calls commonroom_list_objects on Activity with `organizationId`, sorted by `activityTime` descending, with a limit of 15. Entries of type `EmploymentStarted` show contacts taking new roles.

Such an entry doesn't settle the question alone. When the contact's previous role at this company has no `finishedAt`, the new position may be a side role rather than a departure. The skill tells Claude to say which of the two the data shows.